An operations manager at a mid-sized company spends her mornings in Claude and her afternoons hunting for material her company keeps in Seismic. She wonders whether the two can be linked, so that a question typed into Claude can be searched against what Seismic holds.

The Claude marketplace lists a plugin for this, named Seismic. Its one-line description reads "Connect Claude to Seismic MCP for generative search." The link runs through Seismic MCP, and the listing calls the integration the Seismic MCP Connector for Claude. Generative search appears in two of its tools, one that retrieves contents and one that returns an answer or summary.

To set it up, she opens the listing at https://claude.com/marketplace/plugins/seismic and selects "Add to Claude," which opens in a new tab.